**MCP tool results: return only what Claude needs**

An MCP tool's result is the data it hands back to Claude, and all of it goes into Claude's context. The result should therefore hold only the fields Claude needs. In a fictional room booking server, `find_available_rooms` answers a request for a room for six people at 10 a.m. with this:

```json
{"available_rooms": [{"id": 3, "name": "Room 215", "seats": 12}]}
```

The underlying `GET /rooms` endpoint also supplies each room's floor and cost center, but the tool drops both.